An entire migration run once went by without its deny rules, the permission rules that block agents from certain commands. According to `templates/settings.README.md` in the Claude Code Migration Kit, the install of the settings file was silently skipped in what it calls Run 2, so the rules were never active at any point in that run. Two of the kit's prompts, 03 and 04, guard against a missing install: each verifies that `.claude/settings.json` is present and refuses to fan out to parallel agents without it.